A deployment script at a theater box-office company builds its database connection string by gluing fragments together, and the secret ends up tucked as `password=` inside another setting's value. The developer wonders whether the seating-assistant servers will tolerate that after the upgrade.

They won't. After an upgrade from any release, the self-hosted Claude Managed Agents server starts only if the password sits in one of three places:

1. After the username in a URL
2. In the `password` key
3. In the `PGPASSWORD` variable

Putting `password=` inside another value breaks the rule, so the script has to move the secret to one of those places. The username has a rule as well: it can't contain `:`. Fix both in the new release's files, and repeat the check for each connection string in your database settings.